**Worked example: research and submission with SEO by Markifact**

Suppose a site owner has published several new pages and is using SEO by Markifact, a plugin from the Claude marketplace. The plugin relies on Markifact's SEO MCP, a Model Context Protocol connection that links Claude to search engine optimization tools. The scenario is illustrative, and each capability in it is one that Markifact's listing claims.

The owner begins with research, asking Claude which search terms suit the new pages, which other sites link to them, and who else competes for the same searches. These questions match the keyword, backlink and competitor research in the listing, which says the SEO MCP carries it out with Semrush, Ahrefs or DataForSEO.

Next comes a check on whether search engines have taken the pages in. Indexing is the process by which a search engine adds a page to the collection it draws results from, and inspecting indexing is among the MCP's listed functions.

If some pages turn out to be missing, the owner can ask for a submission. Markifact says the MCP submits both sitemaps, which are files listing a site's pages, and URLs, which are individual page addresses. At this point the listing's rule on changes matters: every change waits for the user's approval. The owner should therefore expect to approve a change before it goes ahead.